Hana maintains automation for a media company. She wants to manage the workspaces attached to a service account, but the only administrative credential she holds is an Admin API key, and she has learned that these calls do not accept it. She needs to know where the right credential comes from.

The Claude API's service account workspace endpoints, which add, list and remove workspaces under `/v1/organizations/service_accounts/{service_account_id}/workspaces`, require an OAuth access token with the `org:admin` scope. There are two ways to obtain it.

The first is a login command that requests the scope:

```
ant auth login --scope org:admin
```

The second is a workload identity federation (WIF) rule. The beta API reference points to "Manage WIF with the Admin API" for more. A token from either route satisfies the requirement on all three endpoints, provided it has the `org:admin` scope.